**I was about to fetch my SPIFFE token once and pass the string to the Anthropic Python client. Is that what `identity_token_provider` expects?**

It expects a function, not the token itself. The provider takes no arguments and returns the JWT-SVID (the workload's signed SPIFFE token) as a `str`, and the Anthropic Python SDK calls it before each Workload Identity Federation token exchange. Wrap it in `WorkloadIdentityCredentials` along with the federation IDs:

```python
import os
import anthropic
from anthropic import WorkloadIdentityCredentials
from spiffe import JwtSource

jwt_source = JwtSource()


def fetch_jwt_svid() -> str:
    svid = jwt_source.fetch_svid(audience={"https://api.anthropic.com"})
    return svid.token


client = anthropic.Anthropic(
    credentials=WorkloadIdentityCredentials(
        identity_token_provider=fetch_jwt_svid,
        federation_rule_id=os.environ["ANTHROPIC_FEDERATION_RULE_ID"],
        organization_id=os.environ["ANTHROPIC_ORGANIZATION_ID"],
        service_account_id=os.environ["ANTHROPIC_SERVICE_ACCOUNT_ID"],
        workspace_id=os.environ.get("ANTHROPIC_WORKSPACE_ID"),
    ),
)
```

Notice that `fetch_jwt_svid` is passed by name, without parentheses.